To tidy stored chats, a recipe assistant's developer plans to strip the model's reasoning entries, especially the blank ones, before sending each next turn. The app also has a router that sometimes falls back from Claude Fable 5.2 to Claude Fable 5.1.

Those entries are `thinking` blocks, and with Claude Fable 5.2 on the Messages API they go back unchanged on every turn. That includes the empty ones, so the cleanup step should leave them alone.

The router needs a separate expectation. Claude Fable 5.1 can't read Claude Fable 5.2's thinking blocks. When a router or fallback moves a conversation that way, the API drops them, the request succeeds, and the dropped input tokens aren't billed. Claude Fable 5.1 then runs without that reasoning, which can raise cost and latency on the first turn after the switch.